A Go developer at a marina wants the berth-reservation vendor's key to travel only in request headers, and she is searching the network settings for that option. It sits one level up. In Claude Managed Agents (beta, header `managed-agents-2026-04-01`), a vault credential of type `environment_variable` gives the agent a placeholder that is replaced with the real secret as a request leaves the sandbox. The optional `injection_location` object inside `auth`, a sibling of `networking`, chooses which request parts get the secret, through two booleans: `header` for request headers and `body` for the request body.

```json
{
  "type": "environment_variable",
  "secret_name": "BERTH_API_KEY",
  "secret_value": "your-secret-here",
  "networking": {"type": "limited", "allowed_hosts": ["api.example.com"]},
  "injection_location": {"header": true}
}
```

Go and C# spell it `InjectionLocation`, with `Header` and `Body`; Java and PHP use `injectionLocation`. Self-hosted sandboxes don't yet support this credential type.